Refactored legacy code needs tests, and Anthropic describes three kinds of help with them: creating unit tests for the refactored code, finding where test coverage is missing, and assisting with writing regression tests. Anthropic says Claude Code can do each of these, and its code modernization page groups them under the name "automated testing and validation."